**Q: I assumed the judge in math-proof's siege skill restates the goal every round, polishing the wording as it learns more. Is that how it goes?**

No. In the claims ledger of `/math-proof:siege`, only the newest `[GOAL]` line in force counts as the goal, and the plan brief tells the judge never to write another one merely to re-word it. A further `[GOAL]` line for the same claim is allowed in two situations. One is a change of status: OPEN to PROVED or REFUTED, or back to OPEN when a verify query (a worker's check of a written proof) finds a gap, in which case the PROVED line is also retracted. The other is coming back to a goal proved earlier, after a raised goal did not yield.